Mei leads a platform team and reviews plugins before recommending them to colleagues. Reading through the Claude Security plugin for Claude Code, she reaches the skill that adds a command to a user's home directory and wants to record which settings it declares at the top of its file.

That skill is `install-cli`, and its SKILL.md file begins with front matter, the block of settings between two `---` lines:

```yaml
---
name: install-cli
description: "Write the claude-security command to ~/.local/bin, to run a scan by name from your shell."
disable-model-invocation: true
---
```

Besides the name and the description, the front matter holds one setting: `disable-model-invocation`, with the value `true`. Mei can note that the skill that writes `claude-security` to `~/.local/bin` carries `disable-model-invocation: true`. The file is `plugins/claude-security/skills/install-cli/SKILL.md` in the GitHub repository anthropics/claude-plugins-official.